A bookkeeping assistant begins each session on one model and hands hard reconciliations to Claude Fable 5.2 partway through. The developer wants the earlier model's working to carry over, and he is deciding which model should open the session.

Whether reasoning survives depends on where the conversation comes from. For a switch to Claude Fable 5.2 or Claude Mythos 5.2 on the Claude API:

- From most models, the earlier reasoning (held in thinking blocks) is kept.
- Between Claude Fable 5.2 and Claude Mythos 5.2, it is also kept.
- From Claude Opus 5.6 or Claude Sonnet 5.6, it is dropped.

If his sessions open on Claude Sonnet 5.6 or Claude Opus 5.6, Claude Fable 5.2 takes over without the thinking that came before. Starting on Claude Fable 5.1 preserves it across the handoff.